Bidding closes at a fixed second in an online auction app, and its assistant must be told at once. The developer appends `{"role": "system", "content": "Bidding on lot 14 has closed."}` straight after Claude's last plain-text reply and gets a 400 error.

This is a mid-conversation system message, a `role: "system"` entry inside `messages` in the Claude Messages API, and its position is restricted whenever it carries `text`, `tool_addition`, or `tool_removal` content (tool changes are in beta). Two checks apply. The message before it must be a `user` turn, or an `assistant` turn that ends in a server tool result. After it, either `messages` ends or an `assistant` turn follows immediately. Any other position is rejected with a 400.

The auction app should hold the notice until the bidder's next `user` message and place it directly after that message.